**Reading, locating, or changing a project's notes**

What a user wants to do with a project's notes in Claude Desktop on third-party (3P) decides where to go. For changing or removing a note, the place is **Claude's memory** in **Settings**. For reading a memory file or learning where it sits on disk, the user opens the project's page and clicks the **Memory** row. A click then shows the file, and a right-click offers **Copy path**.